The `disabled` entry under `capabilities.thinking.types` in the Claude Models API tells a caller whether a model accepts this request setting, which turns thinking off:

```
thinking: {type: "disabled"}
```

Anthropic added the entry, with the full path `capabilities.thinking.types.disabled`, on October 5, 2026. It appeared in the responses of both `GET /v1/models` and `GET /v1/models/{model_id}`, reported separately for each model.